An agent that appears in Claude Code as `deploy-tools:reviewer` is the agent `reviewer` from the plugin `deploy-tools`. Every plugin component is namespaced this way, and the prefix is the plugin identifier, which an author declares in the `name` field of `.claude-plugin/plugin.json`. Kebab-case is the style to use. An empty string is not allowed, and neither are spaces, the characters `@` and `:`, path separators, control characters, or bidirectional-formatting characters.

```json
{ "name": "deploy-tools" }
```